Suspicious content arriving in a tool result is flagged before Claude reads it, through a server-side probe that scans incoming results in Claude Code. That probe is distinct from the model deciding whether an action may run. In the requests Claude Code itself makes, that second model sees, among other inputs, the user's messages, CLAUDE.md content, and tool calls, minus some read-only lookups like file reads. It is the auto mode classifier.